Three inputs go into a Claude Managed Agents session at `/v1/sessions`: the ID of an agent, an environment and initial instructions. The first of these refers to an object that must be created beforehand, which makes agent creation a prerequisite for any session. For a developer writing an integration from scratch, this settles which request goes out first, and that request is `POST /v1/agents`.